**`harness_sha`: one writer, one trigger**

`harness_sha` has a single author, the eval runner, and a single trigger, the `--approve-harness` flag. It lives in `_state.json`, where a `/claude-api hillclimb` loop stores its state while repeatedly changing a Claude-powered app and rerunning the eval. Nobody edits the value by hand. The neighboring key `harness_paths` names the files that make up the harness, for example the script that runs the eval and the script that grades it:

```json
"harness_paths": ["eval/run-eval.mjs", "eval/grade.mjs"]
```